When a corporate launcher receives the Claude Code command already split into individual argv tokens, it has nothing to re-evaluate. It performs the organization's setup and finishes with `exec "$@"`. Claude Code delivers its command in this form to the launcher that wraps the processes it starts from its own binary, including the background service and agent view sessions. The variable that names such a launcher is `CLAUDE_CODE_PROCESS_WRAPPER`, which earlier versions than v2.1.208 ignore and which leaves processes unwrapped on Windows.